**Q: Renamed a rejected MCP server in `mcp_servers` and `tools`. Stored conversation histories still mention the old name. Leave them as they are when resuming on Claude Opus 5.6?**

No. Those two renames are enough only for new conversations. In a running conversation that uses the MCP connector, each `mcp_tool_use` block you send back carries the server's name in its `server_name` field, and you need to put the new name there too. The field is `serverName` in the Java and PHP SDKs and `ServerName` in C# and Go.

Be aware that rewriting those blocks edits earlier turns of the conversation. As a result, you might need to drop the failing blocks before Claude Opus 5.6 accepts the resumed history.